**`inference_geo` and the features that share its reach**

`inference_geo` is Claude's data residency parameter. It is generally available (GA) on the first-party Claude API and on Claude Platform on AWS, the Anthropic-operated platform, and it is not supported on Amazon Bedrock, Google Cloud Vertex AI or Microsoft Foundry. Message Batches and the Models API follow exactly that pattern and are also GA. The advisor tool, a server-side tool, covers the same two platforms but is still in beta.